**Manual test run of a `.ps1` status line script on Windows**

These PowerShell lines start a `.ps1` status line script with the working directory, `PATH`, options and module path used by Claude Desktop on third-party (3P) on Windows. Such a script prints the organization's text above the message box. Pasted into a new PowerShell window, the lines show the script's own error messages and then its exit code. The path `C:\Program Files\Example\status-line.ps1` is a sample.

```powershell
Set-Location "$env:SystemRoot\System32"
$env:PATH = "$env:SystemRoot\System32;$env:SystemRoot;$env:SystemRoot\System32\WindowsPowerShell\v1.0"
$env:PSModulePath = "$env:SystemRoot\System32\WindowsPowerShell\v1.0\Modules;$env:SystemRoot\System32\WindowsPowerShell\v1.0\Modules"
'{"session_id":"test","cost":{"total_cost_usd":1.24}}' | powershell.exe -NoProfile -NonInteractive -ExecutionPolicy Bypass -File "C:\Program Files\Example\status-line.ps1"
"exit code: $LASTEXITCODE"
```